The `cold-start-interview` skill of the commercial-legal plugin, in Anthropic's claude-for-legal repository, ends its list of capabilities with a recommended first task. Claude is to say: "Triage an inbound NDA you're sitting on — it's a 2-minute feel-out of how the playbook reads. Or tell me what's on your plate and I'll pick." The playbook here is the set of contract positions that the interview has just recorded in the team's practice profile.